Sachin Malhotra, in his September 2026 article on test impact analysis at Anthropic, argues that running every test on every change works up to a point but does not scale. Continuous integration (CI) gates become increasingly long, expensive and untrustworthy under that approach. He adds a point about coding agents: humans are good at telling which test failures don't apply to them, whereas agents need more context and direction. Given a specific set of valid tests, agents can self-verify and iterate more effectively.